**Q: Does it matter which HTTP status my trace receiver gives Claude Platform when something goes wrong? An error is an error, right?**

It matters a lot, because the Claude API treats the status codes of a failed OpenTelemetry span delivery differently:

| Your endpoint's reply | What the API does |
| --- | --- |
| `408`, `429` or `5xx` | Tries the delivery again later, a limited number of times |
| `400`, `406`, `415` or `422` to a gzip-compressed request | Sends the same spans again immediately, uncompressed |
| `3xx` redirect | Disables the destination |

The redirect is the costly one. A disabled destination (the saved endpoint and credentials that receive your spans) has its spans dropped, and enabling it again doesn't bring them back. Other failing status codes aren't retried.